`/design` and `/slides` are the commands that start a design or a slide deck in Claude Desktop on third-party (3P). On the home screen, a user types one of them in the message box, followed by what they want to make. They belong to the Design and Slides features, which work in Unified Claude. Unified Claude is on by default, while Design and Slides are off until an administrator turns them on.